Binding to one fixed service account, chosen by its ID, is handled by a dedicated object in the Claude API's federation rules, which are managed under `/v1/organizations/federation_rules` with an `org:admin` OAuth access token. Anthropic's API reference describes the object's purpose as "Bind to a fixed service account by ID." The object is named `ServiceAccountTarget`.